Without a second request from the application, a policy decline by Claude Fable 5.2 (`claude-fable-5-2`) can be re-served by a fallback model within the original call. This behavior is documented only for the Claude API and Claude Models on Google Cloud (Anthropic managed), and it is a beta called server-side refusal fallback. The Claude Go SDK reaches it through `client.Beta.Messages.New` with the beta `anthropic.AnthropicBetaServerSideFallback2026_07_01`.

```go
params := anthropic.BetaMessageNewParams{
    Model:     "claude-fable-5-2",
    MaxTokens: 16000,
    Betas:     []anthropic.AnthropicBeta{anthropic.AnthropicBetaServerSideFallback2026_07_01},
    Fallbacks: anthropic.BetaFallbacksParamUnion{
        OfBetaFallbackArray: []anthropic.BetaFallbackParam{{Model: anthropic.ModelClaudeOpus4_8}},
    },
    Messages: []anthropic.BetaMessageParam{ /* ... */ },
}
resp, err := client.Beta.Messages.New(ctx, params)
```